The Messages API and Managed Agents give developers different amounts of control over thinking, the reasoning Claude performs ahead of an answer. With the Messages API, thinking is on by default and the request has a `thinking` field for configuring it. With Managed Agents, thinking is always on, and the product sets the thinking configuration itself. An agent's thinking can still be tuned by setting effort on the agent's model.